**Node version assumed by zoom/scribe-quickstart**

Zoom's scribe-quickstart sample assumes Node `>=24`. The Scribe samples validation in the Zoom plugin for Claude lists this as a caveat and describes the requirement as stricter than many deployment environments actually need. Its advice to anyone building on the sample is to verify their runtime before copying the constraint unchanged.